# Repository configuration in multi-repository self-hosted sessions

A Claude Code self-hosted environment (public beta on Team and Enterprise plans) can give one cloud session several repositories. The runner, the process that executes sessions on your infrastructure, passes every repository to Claude Code as an additional directory. Which of a repository's files take effect depends on the kind of file and on where the session starts.

Instructions load most widely. Each repository's `CLAUDE.md` loads whatever the starting directory is, except in PR Steward sessions, which load no `CLAUDE.md` from the runner. Each repository's skills load as well, provided the session is not a thread in a project.

Project settings are narrower. Claude Code reads them from the directory the session starts in, so no more than one repository's `.claude/settings.json` can act as project settings. For the other repositories, hooks in that file don't run, deny rules don't apply, and `env` values aren't set.

Outside a project thread, the runner's setup determines the starting directory:

- With `--capacity 1`, the default, and the built-in checkout, the session begins in the first repository on its list. That repository supplies the project settings and its `.mcp.json` loads. The others supply neither.
- With a `--capacity` above one, or with a `checkout` hook, the session begins in a per-session directory that holds the checkouts. No repository supplies project settings, no `.mcp.json` loads, and `$CLAUDE_PROJECT_DIR` in a hook command refers to that containing directory instead of a checkout.

Threads in a project follow a stricter rule regardless of starting directory. No repository's `.claude/settings.json` acts as project settings, and no repository's `.mcp.json` or skills load. A skill for those threads has to be added to the runner image.